Noor is building a desktop assistant for event planners, and her testers complain about clicking "allow" for every forecast lookup. She has considered keeping a hand-made list of safe tool names.

Her app is a host for Model Context Protocol (MCP) servers, and MCP tool annotations give it a better signal. A server can annotate a tool to say that it only reads data and that the data comes from an outside service. In the Ruby MCP SDK, those two hints are `read_only_hint: true` and `open_world_hint: true`. A host that sees such annotations can, for example, run the tool without asking the user to confirm each call.

There is a limit she has to design around. Annotations are hints, not guarantees, so her host should rely on them only for servers it trusts.